A runbook for a sports-league scheduling company says to "re-verify every cloud account with Anthropic" after infrastructure changes. The on-call developer reaches the company's Azure subscription in the Verification Portal and can't find any control for it.

Nothing is broken. The control is the **Refresh** button, reached by opening an account on the portal's **Linked accounts** page, which holds the cloud accounts the organization has proved it administers. The button appears only for an AWS account or Google Cloud project linked with the steps in "Link a cloud account". An Azure subscription doesn't have it.

The runbook should also stop treating the click as routine. A refresh is for when Claude Platform on AWS or Claude Models on Google Cloud (Anthropic managed) was set up after linking. It links the new Claude Platform organization to yours, which you can't undo yourself, so check for reasons to wait first.